`anthropic.types` in the Anthropic Python SDK provides `SearchResultBlockParam`, which builds a `search_result` block of content for Claude to cite. Its text is wrapped in `TextBlockParam`. The same module exports `ToolResultBlockParam` for returning results from a tool and `MessageParam` for typing the conversation list.

```python
from anthropic.types import (
    MessageParam,
    TextBlockParam,
    SearchResultBlockParam,
    ToolResultBlockParam,
)

result = SearchResultBlockParam(
    type="search_result",
    source="https://docs.company.com/product-guide",
    title="Product Configuration Guide",
    content=[TextBlockParam(type="text", text="The default timeout is 30 seconds.")],
    citations={"enabled": True},
)
```

The `citations` argument is needed for cited answers, since citations are off by default.